Ask Aya is an AI support tool for domestic workers that the National Domestic Workers Alliance (NDWA) built on Claude. It helps nannies, house cleaners and home care workers with concrete workplace requests, such as drafting a raise request or asking for time off. According to Anthropic's customer case study on the organization, NDWA does not regard these individual exchanges as the tool's full purpose. The alliance sees Ask Aya as a door into something larger than any single negotiation between a worker and an employer.